The one-line run statement describes a billed Claude API latency run before it starts. It covers what will run, how many requests it makes, roughly how long it takes, and which credential variable and base URL it uses. In the `/claude-api latency-optimize` workflow, a user who has already named a budget gets only this line, with no further approval question. A user who will be away receives the same details in the plan stated before they leave.